A lab technician writing an analysis script in Claude Code attaches a picture exported from his microscope software. Claude Code replies:

```text
Unable to resize image — image processing is unavailable and dimensions could not be read from the file header. Please convert the image to PNG, JPEG, GIF, or WebP.
```

He wonders whether the picture is simply too big, but this message points at something else. Claude Code had no image processing available and also couldn't read the width and height from the file's header, the metadata at the start of the file.

The fix is to convert the picture to PNG, JPEG, GIF, or WebP and attach it again. Those four formats help because Claude Code can verify their dimensions from the file header alone, without decoding the image.